A freight routing agent built in C# asks the Claude API to manage its context through `ContextManagement`, the beta request setting for context editing and compaction. For a monitoring chart, the developer wants to know how many tokens were removed. He searches every block in the reply's `Content` and finds no such count.

The Anthropic C# SDK puts context-edit metadata on a separate field of the reply, `BetaMessage.ContextManagement`. That field is nullable, so check it first. Then loop over `AppliedEdits` and read `ClearedInputTokens` from each edit:

```csharp
BetaMessage resp = await client.Beta.Messages.Create(betaParams);

if (resp.ContextManagement is { } ctx)
{
    foreach (var edit in ctx.AppliedEdits)
        Console.WriteLine($"cleared {edit.ClearedInputTokens} tokens");
}
```

The `is { } ctx` pattern skips the loop when the field is null.